# First-day checklist for a Ruby developer on Claude in Amazon Bedrock

Work through these steps to get a reply from the `bedrock-mantle` endpoint, where Amazon Bedrock exposes Claude through the Messages API.

**1. Add the gems.**

```bash
bundle add anthropic
bundle add aws-sdk-core
```

**2. Pick a model ID.** Every ID on this endpoint begins with the provider prefix `anthropic.`, so Claude Opus 5.5 is written `anthropic.claude-opus-5-5`.

**3. Send a message.** The Ruby SDK's client for this endpoint is `Anthropic::BedrockMantleClient`, and it takes the region as `aws_region`:

```ruby
require "anthropic"

client = Anthropic::BedrockMantleClient.new(aws_region: "us-east-1")

message = client.messages.create(
  model: "anthropic.claude-opus-5-5",
  max_tokens: 1024,
  messages: [{role: "user", content: "Hello, Claude"}]
)

text_block = message.content.grep(Anthropic::Models::TextBlock).first
puts text_block.text if text_block
```

The last two lines select the first text block in the response and print it if one exists.

**4. Switch models if access is still unsettled.** Claude Opus 5.5 is not on the open-access list. Any of these is open to all Amazon Bedrock customers and can replace the `model` value:

| Family | Open models and IDs |
| --- | --- |
| Fable | 5.1 `anthropic.claude-fable-5-1`, 5 `anthropic.claude-fable-5` |
| Opus | 4.8 `anthropic.claude-opus-4-8`, 4.7 `anthropic.claude-opus-4-7` |
| Sonnet | 5 `anthropic.claude-sonnet-5` |
| Haiku | 4.5 `anthropic.claude-haiku-4-5` |

The AWS account still needs Amazon Bedrock model access enabled for whichever model you call.

**5. Update Claude Code if you use it.** With Claude in Amazon Bedrock, Claude Code should be on its newest release. One command upgrades it:

```bash
claude update
```